**I assumed the MCP Enterprise Interest Group keeps a big catalog of best practices for rolling out MCP at a company. Where can I browse it?**

That assumption is off: maintaining a general best-practices catalog is not the group's job. The Model Context Protocol (MCP) Enterprise Interest Group has a narrower core mandate, which is surfacing protocol-level requirements. It brings enterprise practitioners together, captures the gaps they report as problem statements and structured recommendations, and channels that material to the relevant Working Groups, where the specification work happens. Governance and best-practice patterns may still come up in discussion, but the group documents them only where they reveal a gap at the protocol level.